A memory store stays on Anthropic's side, along with its version history, even when Claude Managed Agents (beta) runs with a self-hosted sandbox. What your sandbox holds is a working copy. The worker keeps that copy under `/mnt/memory/` while it serves a session that attached the store, syncs changes back, and deletes the copy when it finishes with the session. If the worker exits without running its teardown, the copy remains, and removing it is your job.